Customer ratings at a greeting-card generator are stored with the ID of the Claude model that wrote each verse. The product manager wants average ratings per model family, and the analyst has been tagging IDs by hand in a spreadsheet.

The Models API can supply the tag. On October 1, 2026, it gained a `line` field giving the model line that each model belongs to. Both endpoints returned it:

```
GET /v1/models
GET /v1/models/{model_id}
```

Claude Opus 4.5 and Claude Opus 4.6, for example, both reported `opus`, so their ratings fall into one group with no ID parsing. The analyst can fetch the list, map each model ID to its `line`, and join that map to the ratings table. A model that belongs to no line reported `null`, so the report needs an "ungrouped" row for those.